**A named level instead of a number for thinking**

How much Claude Opus 5.6 thinks is chosen with a word such as `medium`, not with a token count. In the Python SDK, a Messages API call pairs adaptive thinking with an effort level:

```python
client.messages.create(
    model="claude-opus-5-6",
    max_tokens=16000,
    thinking={"type": "adaptive"},
    output_config={"effort": "medium"},
    messages=[{"role": "user", "content": "..."}],
)
```

A call to `claude-opus-4-6` could have used `thinking={"type": "enabled", "budget_tokens": 10000}` in that spot. Carrying the numeric form over fails with a 400 error, since the newer model doesn't accept the `enabled` type with `budget_tokens`.